**Q: I thought Claude Code's Remote Control was strictly for typing from my phone into my laptop's session. Does the connection do anything for sessions on two different computers?**

It does more than relay your own typing. Remote Control connects a Claude Code session running on your machine to claude.ai/code and the Claude app. With cross-session messaging, a Claude Code feature for messages between sessions, that same connection also carries messages between your own sessions on different machines, such as one on your laptop and one on your desktop.

Remote Control is available on Pro, Max, Ultra, Team and Enterprise plans and doesn't support API keys. On Team and Enterprise, an Owner must first enable it in the Claude Code admin settings.